Kwame runs a small MCP client that talks to its server over sHTTP without SSE stream support. He starts long inventory audits, and the message saying that a job is ready to be checked never shows up.

The Model Context Protocol proposal SEP-1686 (Tasks, created 2025-10-20) covers this edge case. When either the client or the server on sHTTP lacks SSE stream support, notifications, including `notifications/tasks/created`, cannot be delivered. A client may then proactively poll with `tasks/get`, using exponential backoff so that each wait is longer than the one before. Kwame can do so with the task ID his client generated.

The approach is nonstandard and meant only as a fallback for constrained environments. It may also cause unnecessary polling attempts if the server doesn't support tasks. The proposal is a historical record of the experimental tasks feature in the `2025-11-25` specification.